**Calculating a compaction trigger for Claude Haiku 5.5**

A support agent runs on Claude Haiku 5.5 through the Messages API. Its logs show that the prompt grows by as much as 15,000 tokens from one request to the next. The team uses compaction at a token threshold, which compacts the conversation once the prompt reaches the size set in `trigger`.

*Step 1: find the price boundary.* Once a Claude Haiku 5.5 prompt passes 100,000 tokens, every token of that request costs 5 times as much, output tokens included. Tokens read from or written to the cache count toward the 100,000, so caching does not keep a prompt under the line.

*Step 2: check the default.* The default `trigger` is 150,000, well past the boundary. Requests between 100,000 tokens and that point would be billed at the higher price.

*Step 3: subtract the largest growth.* 100,000 − 15,000 = 85,000. Set `trigger` a little below 85,000.

*Step 4: compare with a measured case.* In Anthropic's test with 10,000-token turns, a trigger of 90,000 cost 70% less per request than the default. Treat that as directional and measure your own agent.

The other approach is to compact the conversation between tasks, before the prompt passes 100,000 tokens.

One constraint applies if the agent uses message threads, which are in beta. Threads support neither compaction on demand nor most context editing. On the Claude API, Claude Platform on AWS, and Claude in Microsoft Foundry, they accept one form of threshold compaction.